`extra_body` is the SDK option for adding `user_profile_id` to the request body yourself when you use an earlier SDK version on Amazon Bedrock's `bedrock-runtime`. The field holds the user profile ID that attributes a request to an end customer. Several languages name the option differently: Ruby has `request_options: {extra_body: {...}}`, TypeScript has `body`, PHP has `extraBodyParams`, Java has `.putAdditionalBodyProperty()`, Go has `option.WithJSONSet()`, C# has `MessageCreateParams.FromRawUnchecked()`, and Rust has `.extra_field()`.